"Quick Probes" is the sixth step of the Contact Center Android 5-Minute Preflight Runbook in the Zoom plugin for Claude, and it lists three tests for a Zoom Contact Center integration. The first is that the engagement context/status APIs return valid values. The second is that the start/end flow works once end-to-end for the target channel. The third is that listener callbacks fire on switch and end events without stale state.